Researchers who want a trial's data can request it a set number of years after completion of the primary endpoint, through a named person, awardee institution or data repository; both the number and the contact are left for the protocol author to fill in. The same sample wording promises registration at ClinicalTrials.gov, submission of results information to that site, and every attempt at publishing in peer-reviewed journals. It is the customizable example under "Publication and Data Sharing Policy" in the template of the clinical-trial-protocol skill, in Anthropic's anthropics/healthcare repository.